The Claude Platform on AWS and Claude on Amazon Bedrock are two paths by which AWS customers can build on Claude models. When Anthropic announced general availability of the Claude Platform on AWS on May 11, 2026, it said Claude remained available on Amazon Bedrock. According to Anthropic, the two differ in who operates the service and in which features are available.